**How does my authorization server know that the user picked "Continue with Claude" rather than my normal login?**

Look at the parameters on Claude's authorization request. When a person adds your MCP connector, Claude sends a request to your authorization server asking for access to the person's account. If the person selected **Continue with Claude** in Claude's **How do you want to sign in?** dialog box, that request carries one more parameter:

```
idp_hint=claude
```

With that hint present, your server goes on to send its own sign-in request to `auth.claude.com`, optionally after showing a page of your own. A person who selects **Use a different login** gets your usual login page. Sign-in with Claude for connectors is in beta, for remote connectors with a Verified directory listing.